`flatten_asm`, the function that turns hierarchical ASM JSON into a pandas DataFrame with one row per measurement, has a three-step usage pattern in the instrument-data-to-allotrope flattening guide (bio-research plugin, anthropics/knowledge-work-plugins). The ASM file is loaded with `json.load`, the function is called with the `"cell-counting"` technique, and the DataFrame is written to CSV with `index=False`:

```python
with open("asm_output.json") as f:
    asm = json.load(f)

df = flatten_asm(asm, "cell-counting")
df.to_csv("flattened_output.csv", index=False)
```